**Q: A colleague mentioned trying something called Claude Code Security a while back. That's the same thing as Claude Security, just renamed, right?**

Yes. Claude Security, Anthropic's tool for scanning codebases for vulnerabilities, was previously known as Claude Code Security. Before the public beta, it ran as a limited research preview in which hundreds of organizations of all sizes tested it, using it to scan their code and generate targeted patches. Anthropic said feedback from those organizations shaped the public beta release, which made Claude Security available to all Claude Enterprise customers and came with scheduled and targeted scans, easier integration with audit systems, and improved tracking of triaged findings.